**Two ways to ask for structured output in the Python SDK, and I can't tell which is current**

New to the Claude API. Some snippets use `output_format`, others use `output_config`. Which one should I learn for `anthropic` 1.x?

**Answer:** Learn both, because they take different values. A raw JSON schema dict belongs under the `"format"` key of `output_config`. A type, meaning a Pydantic model or class, goes in `output_format` on the `parse()`, `stream()` and `tool_runner()` helpers or the non-beta `messages.count_tokens()`. Those helpers accept no other kind of `output_format` value in 1.x.

```python
# Order is a Pydantic model

# Schema as a dict
client.beta.messages.create(
    ...,
    output_config={"format": {"type": "json_schema", "schema": Order.model_json_schema()}},
)

# The type itself
client.beta.messages.parse(..., output_format=Order)
```

Both calls above use the beta namespace. When you already have the model class, the `parse()` form is usually the better choice.